A join token for live streaming a Zoom webinar is retrieved through the API named Get a webinar's join token for live streaming. Two classic OAuth scopes list that API and nothing else, both under the wording "View live streaming webinar token information". According to the partner-built Zoom plugin's reference in Anthropic's knowledge-work-plugins repository, they are `webinar_token:read:live_streaming` and the admin variant `webinar_token:read:admin:live_streaming`.